Sam, a backend developer, gives an agent a place to keep notes and is puzzled by the log. The first turns deal with note files, and the review he asked for appears only later. He wonders whether something is misconfigured.

The same order appears in Session 1 of the Claude Cookbook's Python notebook on memory and context management, run on Claude Sonnet 4.6 (`claude-sonnet-4-6`) with the memory tool, a file-based store under `/memories`. Asked to review a multi-threaded web scraper, Claude Sonnet 4.6 first checked its memory with `view /memories` and found the directory empty, since the notebook had just cleared it. On the second turn it used `create` to write `/memories/review.md`:

```text
🔧 Memory tool: view /memories
✓ Result: Directory: /memories
(empty)

🔧 Memory tool: create /memories/review.md
✓ Result: File created successfully at /memories/review.md
```

Only on the third turn did it deliver the code review, which identified a race condition.